If one identity provider issues tokens to several workloads, `auth.claude.com` will accept whichever of those tokens fit the matching settings of a Linked billing (beta) app on Claude Platform. Developers should therefore tighten the match as far as their back end allows. In the app's client authentication settings, this is done with claim conditions under **Advanced match options** or with a **Subject pattern** for the `sub` claim.